The stakeholder-update skill in Anthropic's Product Management plugin advises that an executive update lead with the conclusion, not the journey. According to the skill, executives want "we shipped X and it moved Y metric" and not "we had 14 standups and resolved 23 tickets." It also says that asks must be specific, giving "Decision on X by Friday" as the model and "support needed" as the version to avoid.